**After the estimates are revised, what does the earnings-reviewer plugin do about valuation? I mostly want to know whether the comps always get refreshed.**

The comps refresh is conditional. Step 10 of the earnings-analysis skill's workflow, in Anthropic's financial-services repository, updates the comparable company multiples if the peer group has reported. The step as a whole works from the updated estimates and has four parts. It recalculates the DCF (discounted cash flow valuation) using the updated cash flows, updates the peer multiples under that condition, and determines a new fair value. The fourth part is deciding whether the price target changes.